Hiring for classroom aides feels slow to Priya, a school network's staffing lead, but she cannot say whether people wait too long, fall away midway or come from the wrong places. Three metrics in the `recruiting-pipeline` skill of Anthropic's HR plugin (anthropics/knowledge-work-plugins) match her three suspicions. Pipeline velocity is defined as days per stage, so it shows how long candidates spend in a stage such as Screen or Interview. Conversion rates are defined as stage-to-stage drop-off, which reveals where candidates leave between one stage and the next. Source effectiveness is defined as which channels produce hires, so a channel is judged by the hires that it yields. Priya can check velocity for the waiting, conversion rates for the losses and source effectiveness for the question of where to look.